Sometimes a user wants to keep sending messages to Claude while an interactive app stays in view and updates. For MCP Apps, the interactive interfaces that appear in Claude conversations, the display placement built for this is the side panel. It sits beside the chat on Claude's web and desktop surfaces. Not every organization or conversation has it, which matters when planning how an app will be shown.